**The `container` ID on resuming requests**

A `container` object returned by any response of a turn has to be followed up: with Resumable Messages (Claude API beta), send the latest container ID on each resuming request. This goes with the rule for server tools, which the API runs. A `pause_turn` response has `stop_details.resumption` and no incomplete block. When you resume it with its token, the API runs each server tool call that has no result, apart from skipped calls.